**`client_secret` in Google sign-in for Vertex AI from Claude's Office add-ins**

The `client_secret` of the Google OAuth client that an organization created during setup is required to redeem the authorization code when Claude's Office add-ins sign in to Google for Vertex AI. This value is provisioned into the add-in's configuration on each user's machine. It is sent only to `oauth2.googleapis.com`, during token exchange. Anthropic does not have it.